**Thinking blocks between server tool calls in one Claude response**

One Claude API response that uses server tools may contain a call, a thinking block, and then another call. The capability responsible applies to client tools as well. Its effect is on the position of thinking blocks, and chaining several calls doesn't depend on it, so a model such as Claude Sonnet 5.5 can make a sequence of tool calls either way. This placement of reasoning among tool calls is called interleaved thinking.